**Q: Since the entity descriptions disambiguate everything, I assume Claude won't merge things that ought to stay separate. Right?**

Not guaranteed. Over-merging is a known failure mode of Claude-driven entity resolution, the step that clusters name variants into canonical entities. The Claude Cookbook knowledge graph guide, which resolves with `claude-sonnet-5-5`, warns that a specific mission like "Gemini 12" may get folded into the broader "Project Gemini" precisely because their descriptions overlap.

There is an opposite failure too: a name left out of every cluster drops from the graph. Dropped names lose nodes, while over-merging loses precision, and both deserve a spot-check. Print each canonical name with its aliases and read the list. In the guide's sample run, "Gemini 12" and "Project Gemini" stayed separate.